Early users of an unfinished Claude Code slash command can be told what to expect inside the command itself. Its frontmatter reads `description: Beta command (v0.9.0)`, a notice says features may change, and a status block reports the version, experimental stability, limited support and encouraged feedback, followed by known limitations. Three placeholder subcommands invite participation: `/command report-issue`, `/command suggest` and `/command join-beta`. That beta release approach is set out in the marketplace-considerations reference of the command-development skill in Anthropic's plugin-dev plugin.